**The renewal command itself errored out. Next step?**

*Ruby `anthropic` gem, expired `ant` sign-in, 401s from the Claude API. I was told `ant models list` renews it, but that command failed too.*

Sign in again with the `ant` CLI:

```bash
ant auth login
```

Inside Claude Code, type it at the prompt as `! ant auth login`. Then retry the Ruby call.

Should the 401 persist after a fresh sign-in, check whether `ant` and the gem are reading different folders; `XDG_CONFIG_HOME` is the setting to look at. For background, the gem, through at least version 2.22.0, reads an `ant auth login` sign-in without ever renewing it. That's why `ant models list` is the first remedy, signing in again is the second, and the folder check comes last.